**One builder function or two?**

*I'm writing a helper that formats retrieved pages for Claude. Do results returned by a tool need different fields from the ones I put in the user's message?*

One helper is enough. In the Claude Messages API, a `search_result` block looks the same in both positions:

```json
{
  "type": "search_result",
  "source": "https://docs.company.com/overview",
  "title": "Product Overview",
  "content": [{ "type": "text", "text": "Acme Dashboard is a monitoring tool for distributed systems." }],
  "citations": { "enabled": true }
}
```

It can sit directly in a user message or inside the `content` of a `tool_result`. A shared helper also keeps the `citations` setting consistent, which matters: all search results in a request must have citations enabled, or all must have them disabled, and a mixture results in an error. The default is disabled.